The Canva connector for Claude provides 17 tools, as shown on its Claude marketplace listing. Judging by their names, they fall into six areas: finding and reading designs (six tools), importing (two), exporting (three), folder organization (three), commenting (one) and design generation (two). Examples include search-designs, import-design-from-url, export-design, create-folder, add-comment-thread-to-design and generate-design.